**When Claude calls one of my tools through the Java SDK's tool runner, do I have to pull the arguments out of raw JSON myself?**

No, the SDK parses them for you. In the Java SDK's tool runner, a beta feature that executes tools and returns their results to Claude, you build each tool with `BetaRunnableTool.of`, imported from `com.anthropic.helpers.BetaRunnableTool`. Its first argument is an input class, and its second is a lambda that fires whenever Claude calls the tool. The lambda is handed an instance of that class with the arguments already filled in, so you read ordinary fields:

```java
@JsonClassDescription("Get the current weather in a given location")
static class GetWeather {
    @JsonPropertyDescription("The city and state, e.g. San Francisco, CA")
    public String location;

    @JsonPropertyDescription("Temperature unit, either 'celsius' or 'fahrenheit'")
    public String unit;
}

BetaRunnableTool getWeather = BetaRunnableTool.of(
    GetWeather.class,
    input -> BetaToolResultBlockParam.Content.ofString(
        "Sunny in " + input.location + ", unit: " + input.unit));
```

Here `input` is a `GetWeather`, which is why `input.location` and `input.unit` are available directly.